**`src/Foundry/Services/` and its `Mantle` counterparts**

Files in `src/Foundry/Services/` of the anthropics/anthropic-sdk-php repository have `Mantle` counterparts in `src/Bedrock/Services/`. The repository's `REVIEW.md` tells reviewers of the Anthropic SDK for PHP to report as "Important" a change to a Foundry file that its `Mantle` counterpart does not get, or the reverse. The exception is a case where the platforms differ on that point.